Kenji handles IT for a chain of cycling shops. A colleague wants to install an analytics add-on in Claude, and Kenji's first questions are practical: what does it consist of, and which outside address does it talk to?

The "What's included" part of the Claude marketplace listing for Google Analytics by Markifact answers both. The plugin has three pieces. One is a connector named Markifact, which connects to `api.markifact.com`; that is the address Kenji was asking about. The other two are skills, named `getting-started` and `google-analytics`. The first covers learning the plugin's workflow, and the second covers working with Google Analytics 4 (GA4) through Markifact. His inventory entry is short: one connector, one listed host, and two skills.